Claude has recommended that Mei, a backend developer, split one database table into two. The recommendation sounds plausible, but she mentioned a reporting constraint early in the chat and isn't sure it was taken into account.

Her doubt is about the route to the answer, and the AI Fluency framework calls the matching skill Process Discernment. As taught in Claude Academy's AI Fluency Framework Foundations course, it is one of three types of Discernment, the competency of evaluating AI work. Process Discernment assesses how the AI arrived at its output, looking for logical errors, attention gaps, or inappropriate reasoning.

Mei rereads Claude's explanation with those three in mind. A conclusion that doesn't follow from its premises would be a logical error, and an overlooked reporting constraint would be an attention gap. Reasoning unsuited to her system would be the third kind of problem.